Some bucket errors call for a retry and others for a person. A platform offering Enterprise Frontier Safeguards (EFS) on Claude Platform retries after a minute when Messages API requests return a 503 once a workspace has a bucket, and it holds real traffic until the setup is verified. That error is `storage_not_ready`. When registering a customer's bucket with their user profile ID fails for want of a grant, the platform turns to its Anthropic account team and never resends the registration with the ID removed. That error is `grant_required`.